A procurement analyst named Tobias has to write a one-paragraph summary of each coding tool his company is considering. His manager asked him to separate what a vendor says about itself from what has been independently checked.

For Grok Build, the AI coding platform on Claude Marketplace labeled "Powered by Claude", the headline pitch is short. The listing reads: "Build your AI software factory with the platform trusted by the world’s most demanding engineering organizations." Two things are packed into that sentence. The product is presented as a way to build an "AI software factory", and it is said to be trusted by the world's most demanding engineering organizations. Both statements are the listing's own claims, so Tobias files them under the vendor's description and quotes the wording exactly, with the Claude Marketplace listing as the attribution.